Finding outside counsel for a specific matter is the stated purpose of TopCounsel by The L Suite, a plugin in the Claude marketplace whose recommendations come from in-house counsel. Only one entry appears in the plugin's list of tools, and its identifier matches that purpose closely. The tool is called `find_outside_counsel`, written in lowercase with underscores between the three words.